**A colleague told me that once a Claude Tag Bundle gets applied to Slack channels by name pattern, the API can no longer edit it. Is that true?**

It isn't. What your colleague describes is a channel rule, which applies a Bundle to channels by name, and a channel rule doesn't stop the Claude Tag API from changing the Bundle.

The API, in beta and limited to Claude Enterprise organizations, can change a Bundle that is attached to any of these:

* Channels
* Group direct messages
* Workspaces
* Your Slack defaults, meaning Claude Tag's **Slack** page in claude.ai

Most other kinds of attachment are unsupported, for example one to a project or to a whole Enterprise Grid, and those do block most edits.